A community college instructor is assembling a course handout that lists every piece of software her students will use, with its license next to it. One entry is the add-on that sets up their handheld maker kits, and she has noticed that part of it was copied from another project.

The add-on is the cwc-makers plugin for Claude Code, which onboards the Code-with-Claude Makers Cardputer kit, and it is licensed under Apache-2.0. Its skill content, used by `/m5-onboard` and `/cardputer-buddy`, is vendored (copied in) from the `moremas/build-with-claude` repository on GitHub. That upstream repository is also licensed under Apache-2.0.

On her handout, she can write Apache-2.0 beside cwc-makers and Apache-2.0 beside `moremas/build-with-claude`, noting that the plugin's skill content comes from that repository.